The Meeting.ai notetaker can be sent to an online meeting by asking Claude, once the Meeting.ai connector links Claude to the user's Meeting.ai account. The connector's Claude marketplace listing gives this sample request: "Send the Meeting.ai notetaker to my Google Meet and take notes". One condition applies, which is that sending the notetaker to an online meeting requires a subscription plan.